Users of a product manager's internal tool ask two kinds of questions about each report: pinpoint ones ("what was the figure?") and broad ones ("sum it up"). She has been serving both from one search and wants a path for each.

The Claude Cookbook recipe "Multi-document agents" (published March 2, 2024), which runs LlamaIndex in Python with Claude Opus 5.5, builds two indexes per document. A vector index supports retrieving specific context, and a summary index supports summarization. Calling `.as_query_engine()` turns each into an object that can be queried. Here `city_docs[wiki_title]` is one city's loaded Wikipedia text:

```python
from llama_index.core import SummaryIndex, VectorStoreIndex

vector_index = VectorStoreIndex.from_documents(city_docs[wiki_title])
summary_index = SummaryIndex.from_documents(city_docs[wiki_title])

vector_query_engine = vector_index.as_query_engine()
summary_query_engine = summary_index.as_query_engine()
```

The recipe repeats this for every document, then hands both engines to that document's agent as tools.